**My MCP tool entry shows up fine when I read the agent back, policy and all, yet the tool ignores it. How can a saved setting do nothing?**

Seeing the entry in the response doesn't prove that it matches a tool. With Claude Managed Agents on Amazon Bedrock (beta), an entry in an MCP toolset's `configs` takes effect only when it uses the tool's exact name from the AgentCore Gateway's tool list. With any other name, the entry still appears on read-back, while the tool follows the toolset's `default_config` (`defaultConfig` in Java and PHP, `DefaultConfig` in C# and Go).

Compare your entry with the gateway's list. The gateway names tools `<target>___<tool>`, so `search_tickets` on a target named `tickets` must be written `tickets___search_tickets`.